**Worked example: child agents behind a reverse proxy**

A platform team runs Model Context Protocol (MCP) servers behind a reverse proxy. A parent agent spawns child agents that call those servers. During a production incident, the team cannot tell which parent a child agent descended from. It decides to bring the case to the MCP Enterprise Interest Group (Enterprise IG).

*Does it fit the group?* The Enterprise IG identifies and documents requirements gaps that enterprises meet when deploying MCP in production and that the protocol does not yet address. Identity propagation and gateway behavior are two of its areas, alongside authentication integration, audit and compliance, scalability and resilience, and configuration management.

*The identity part.* This falls under identity propagation and session context, which defines how verified identity is surfaced and conveyed across clients, servers and downstream services for policy enforcement and audit. It is adjacent to authentication but a separate focus. Spawned and delegated agents are in scope, and the team's missing ancestry is a question of identity lineage. Least-privilege for child agents, descendant revocation and auditability across multi-agent chains are the neighboring topics.

*The proxy part.* The gateway and proxy scope covers traffic routed through API gateways, load balancers, reverse proxies and security proxies. MCP moved to a stateless protocol core in the 2026-07-28 release, so the team does not frame its case around session affinity. It uses the gaps that remain in a stateless model: header and context propagation, authorization handoff across proxies, and policy enforcement at the gateway.

*The output.* The team writes the incident up as an anonymized production failure scenario. As a problem statement, it joins the evidence base used to prioritize specification work.